**Q: In a thread of a project with a project chat, can I let Claude keep using a LAN site in the built-in browser while I'm away? This is Claude Desktop 3P.**

In version 20.12914.0 or later, choose **Allow for this session**. The site needs a private IPv4 address, a single-label name (such as `wiki`), or a name ending in `.local`, `.lan`, `.intranet`, or `.home.arpa`.

Claude then uses the site in that thread without asking for up to 24 hours or until the app quits, also while nobody is there. It still asks before running a script that it wrote there, and on a page that embeds another site.

The choice isn't offered where `mcpPersistentAlwaysAllowEnabled` is `false`, and it doesn't apply in a scheduled task's run.